**Vendr Software Pricing Tools**

Vendr Software Pricing Tools is a plugin listed in the Claude marketplace on claude.com. Its listing describes it as a set of Model Context Protocol (MCP) tools for Vendr software pricing insights. With it, users can get three kinds of information: price estimates, company information and product catalog data. The marketplace page offers an "Add to Claude" link for the plugin.